The severity of the findings decides which action an automated pull request review takes in anthropics/claude-cookbooks. Critical issues that must be fixed before merging lead to REQUEST_CHANGES, sent with `--request-changes`. Suggestions or minor issues that don't block a merge lead to COMMENT, sent with `--comment`. Code that looks good, with no significant issues, earns APPROVE, sent with `--approve`. This three-way mapping is Step 3, "Determine review outcome", of the `review-pr-ci` command.